**Q: I've tested my own UIs by hand for years. What does Claude's computer use give me that I don't already have?**

The key advantage has two parts. First, Claude can catch issues that you might miss during manual testing. Second, it can run the same tests consistently every time you change your code. Computer use makes this possible by letting Claude control a desktop environment directly: it opens your application in a browser, executes each test case, takes screenshots to verify visual behavior, and documents what passed or failed.

Manual checking still has a place. Review what Claude reports and verify important results yourself. You also supply the specific test cases and clear success criteria that Claude works from.